**Close KPIs in Anthropic's close-management skill: which ones, and what targets?**

Five metrics are listed for tracking over time in the close-management skill of Anthropic's finance plugin. Close duration is the number of business days from period end to hard close, when the financial statements are finalized, and it should be reduced over time. Adjusting entries after soft close are the entries posted during management review, and these should be minimized. Late tasks are those completed after their deadline, with a target of zero. Reconciliation exceptions are reconciling items that require investigation, to be reduced over time. Restatements or corrections are errors found after close, and their target is also zero.